**Testing `KexAlgorithms` for Claude Desktop SSH remote sessions**

`KexAlgorithms` is the SSH server setting that must include `ecdh-sha2-nistp521`, the key exchange that Claude Desktop SSH remote sessions need on the host and on any jump host. Test it from a terminal on a device, substituting the name of the host or jump host:

```
ssh -S none -o KexAlgorithms=ecdh-sha2-nistp521 <host>
```

Add `-p <port>` when the port isn't 22. The message `no matching key exchange method found` means that you should add `ecdh-sha2-nistp521` to the setting and reload the SSH server.